**Which config key turns Research on or off?**

*Admin here. I can't find the Research setting for Claude Desktop on 3P, and one user says the option is missing from her menu.*

Research has no configuration key of its own in Claude Desktop on third-party platforms (3P). The feature, offered in the **+** menu of the message box in version 20.24353.0 or later, normally searches the web and the user's connectors and writes a report with sources.

What it can reach depends on web search. If you turn off web search, or your inference provider has none and you configure none, Research searches only the user's connectors. In that situation the **+** menu doesn't offer **Research** to a user who has no connector, which may explain your user's missing option.